A program manager receives a comparison of design options and notices that it has fewer rows than the engineer originally requested. He needs to know whether something was skipped and why.

Anthropic's Claude for Manufacturing plugin is designed to make that gap visible. Its design-space-explore skill tests whether each requested CAD parameter is driving, meaning that changing it regenerates dependent geometry. A parameter that fails the test is not a reason to abandon the run. The skill tells Claude to generate variants for the parameters that do drive geometry and to name the ones that were requested but can't be honored, listing them as `requested_not_driving` on the manifest.

With that entry in place, `trade-study-report` can state that part of the requested design space was not actually explored, rather than silently reporting fewer rows with no explanation.